A solar-panel installer's quoting agent runs shell commands on company servers and also looks up products on the web. The developer wants one list of reachable hosts and wonders where to enter it.

On a Claude Managed Agents self-hosted sandbox there are two separate paths to control. Traffic from the sandbox itself, such as a download started from `bash`, has no default restriction. It goes wherever your VPC or firewall permits, so limiting it is your task. The environment config, `{"type": "self_hosted"}`, has no networking sub-fields for it.

The `web_search` and `web_fetch` tools take the other path. They run on Anthropic's servers in both `cloud` and `self_hosted` environments, so the installer's firewall doesn't apply to them. Govern them in the agent toolset: `enabled` turns a tool off, and `allowed_domains` or `blocked_domains` narrows it. The organization's web settings on the Console's Capabilities page apply to them too.